An internal tools developer at a marketing agency is asked to build a small admin dashboard covering the Slack workspaces and channels in the company's Claude setup. She searches the TypeScript client for a top-level Slack object and comes up empty.

What she wants is Claude Tag administration. The Anthropic TypeScript SDK places it in the beta namespace `client.beta.organization.claudeTag`, with three resources that map to paths under `/v1/organizations/claude_tag/`: `slackChannels` (`.../slack_channels`), `slackWorkspaces` (`.../slack_workspaces`) and `bundles` (`.../bundles`). All three have a `list` method, which suits a dashboard's first screen:

```typescript
const channels = await client.beta.organization.claudeTag.slackChannels.list({ ...params });
const workspaces = await client.beta.organization.claudeTag.slackWorkspaces.list({ ...params });
const bundles = await client.beta.organization.claudeTag.bundles.list({ ...params });
```

In each call, `params` stands for the request parameters.